A laundromat chain's maintenance bot replies to every tool call it sees, including Claude's request to read a washer manufacturer's page. For that one, the bot has no function to run.

It shouldn't answer that call. In the Claude API, a `server_tool_use` block is a call the API executes itself, and it needs no `tool_result`. Only `tool_use` blocks, the client tool calls, are the bot's job. With the Anthropic Python SDK, filter on the block type:

```python
tool_results = [
    {
        "type": "tool_result",
        "tool_use_id": block.id,
        "content": run_my_tool(block),  # the bot's own function
    }
    for block in response.content
    if block.type == "tool_use"
]
```

The condition skips text and `server_tool_use` blocks and yields one result per client call, each tagged with that call's `id`. Send the list as the entire content of the next user message, with the same `tools`.